Building a grant budget, drafting an appeal or updating board slides in Docs, Sheets and Slides is what Anthropic suggests nonprofits do with Claude for Google Workspace. For teams whose files are in Excel, Word and PowerPoint, the matching product is Claude for Microsoft 365. Anthropic's example for that product is converting a program budget into a deck for the board.